**Which Opus, Sonnet and Haiku versions can back an agent in the Console builder? I had the impression Haiku wasn't included.**

Haiku is included. The Claude Console's builder for Claude Managed Agents supports thirteen models across these three families:

- **Opus:** `claude-opus-5-6`, `claude-opus-5-5`, `claude-opus-5`, `claude-opus-4-8`, `claude-opus-4-7`, `claude-opus-4-6`, `claude-opus-4-5-20251101`
- **Sonnet:** `claude-sonnet-5-6`, `claude-sonnet-5-5`, `claude-sonnet-5`, `claude-sonnet-4-6`
- **Haiku:** `claude-haiku-5-5`, `claude-haiku-4-5-20251001`

Two of the IDs end in a date, `claude-opus-4-5-20251101` and `claude-haiku-4-5-20251001`, so copy them in full. Fable and Mythos models are supported as well. Whichever model you choose, the Console agent builder is in beta on every one of them.